Listing payrolls, running a payroll, recording time and listing time records each correspond by name to a tool that Claude can get through a marketplace plugin. For payrolls the names are `list_payrolls` and `run_payroll`, with payroll runs open only to eligible customers. For time they are `record_time` and `list_time_records`. All four belong to Gusto, the Claude marketplace plugin for querying and analyzing payroll and people data in a Gusto account.